For months, a novelist named Gideon has kept a habit: whenever a chat with Claude about his manuscript grows long, he writes his own recap and pastes it into a fresh chat, worried the old one will hit a ceiling. He pays for a Claude plan and wonders whether the chore is still needed.

It usually is not, provided code execution is enabled. For users on paid plans with code execution enabled, Claude automatically manages long conversations. When a chat approaches its context limits, meaning the amount of conversation it can take in, Claude summarizes earlier messages on its own. Most such users therefore rarely encounter length limit errors in normal use. Gideon should confirm that code execution is enabled and then keep working in one chat. The error can still appear in rare cases, such as a very large first message.